A backend engineer at a logistics startup runs Claude behind a feature that answers drivers' questions, and her manager has asked two things at once: why the monthly bill is what it is, and whether replies could come back faster without getting worse. She wants a talk that treats spending, speed and answer quality together, because changing one seems likely to move the others.

Anthropic's Code w/ Claude 2026 event includes a session on this subject, titled "The thinking lever". It covers thinking budgets, effort levels, and the cost, latency, and quality tradeoffs involved in them. Those three tradeoffs match her manager's questions: cost is the bill, latency is the wait for a reply, and quality is how good the reply is.

A recording is offered on the session's page, https://claude.com/code-with-claude/session/ldn-the-thinking-lever, under the label "Watch recording".